A support lead named Tomás has a dozen tickets about the same crash in his company's web app. Before the morning meeting he needs to know which error it is, where in the code it happens, and which customers were hit. His team tracks errors in Honeybadger.

Honeybadger's official MCP server, offered as the Honeybadger plugin in the Claude marketplace, covers each of those steps from an AI assistant. Its listing says that the assistant can search errors, inspect stack traces, and identify affected users, which matches Tomás's three questions. For a closer look at what happened around the crash, the assistant can query logs and events with BadgerQL. The same server also lets the assistant manage dashboards, alarms, and check-ins, so Tomás's team could handle that follow-up work through the assistant as well.